**Pull request description: try message threads in our Claude API coding agent**

**Why.** The agent makes many calls over one growing conversation, and prompt caching is already on. Caching saves the model from re-reading the prefix (the part of the prompt it has seen before), but it does nothing about the upload. Every call still transmits the full conversation, and the Claude API handles all of it again before the model begins. A message thread removes that repetition: after the conversation's first call, each request sends only its new messages.

**What changes.** Threads are configured through the `thread` request field. I took the request shapes from Anthropic's Message Threads documentation and did not guess at them. An SDK helper exists for threads, and a helper or tool runner can add `thread` by itself, so I also inspected requests as sent.

**What stays.** Caching remains on. A thread caches nothing and the model still reads the whole conversation, so timings compare caching alone with caching plus a thread.

**Please review.**
- A thread holds certain request fields fixed. Confirm that the agent changes none of them mid-conversation.
- Some features are unsupported with threads. Compare the agent's features with the documented list.
- Threads have their own errors. Check that our handling accounts for them.

**Decision needed before merge.** Message threads carry data retention terms. Whether to accept them is up to us as the developers of this application, and a speed gain does not settle the question. Please read the retention terms and state a yes or no in the comments.